**Q: We have a handful of Slack channels that all need the same GitHub repos in Claude Tag. Do I have to pick the repos channel by channel?**

No. Put the repositories in a bundle, which gives a group of places the same set. A place is all of Slack, one workspace, or one channel, and the bundle's places decide which channels can use its repositories.

Go to **Organization settings > Claude Tag** (`claude.ai/admin-settings/claude-tag`). Under **Claude's access**, select the **Bundles** tab, then open an existing bundle or click **Add** to create one. From there you add the repositories and choose where the bundle applies. Granting repositories this way takes the **Owner** role or the **Claude Tag Admin** permission in your Claude organization.